Bugs and security each appear under more than one heading when support tickets are grouped by customer purpose. A bug report counts as feedback, yet a software bug counts as a technical issue. A suspicious activity report goes to security concerns, whereas an urgent security issue goes to emergency support. That arrangement is found in Anthropic's sample user intent categories for routing tickets with Claude.